A person working on a document in Google Docs, a sheet in Google Sheets, or a deck in Google Slides can have Claude open beside the file, in a sidebar. This placement lets the user work with Claude from within the Google app. The sidebar comes from Claude for Google Workspace, Anthropic's add-on, in public beta on all paid plans as of October 6, 2026.